**Getting claude.ai skills into Claude Code without installing them**

A person who turns on a skill in claude.ai settings doesn't have to copy it anywhere to use it in Claude Code. The same goes for skills an organization provides on claude.ai and for Anthropic's built-in ones, including `pdf` and `xlsx`. Claude Code picks up whatever is enabled for the account in Cowork sessions and cloud sessions, and also in the terminal when the session is signed in with a claude.ai account on v2.1.273 or later. Skills that arrive this way are called synced skills.